Setup notes for new volunteers on an animal shelter's adoption-listing tool say, "Log in from the terminal, then choose the organization." One volunteer reports that she was never asked for an organization and wonders whether she broke something.

Nothing went wrong. The command in question is the sign-in for `ant`, the Claude Platform CLI:

```bash
ant auth login
```

It opens the browser, and on the first sign-in there are up to two selections. The organization choice comes first, but only for people who belong to more than one organization. The workspace choice follows. The author of the notes belongs to both his employer's organization and the shelter's, so he picked an organization and then a workspace. The volunteer belongs to one, so she picked only a workspace. Accurate notes would read: select an organization if you belong to several, then select a workspace.